**Q: I believe clinical-note-extract's default weight limit starts well below one kilogram. Is that true, and what about age and height?**

A: It's true: the default weight range is 0.3–700 kg. In the clinical-note-extract skill in Anthropic's anthropics/healthcare repository, the default plausibility ranges for patient measures also set age at 0–130 years and height at 20–275 cm. They apply only when the schema omits `range` for the variable. All three are sanity bounds, not normal ranges, so they do not describe typical patients. The skill regards a value beyond them as almost certainly a unit or transcription error, to be flagged and not dropped.